**The order in which to read a plugin scan's fields**

A tool that reports every `reason` from a Plugins API content scan as a problem in the plugin's files will sometimes be wrong. Some of those values only say why the scan itself errored, and in those cases the `content_scan` object carries no `assessment`. The field that tells the cases apart is `status`, so check it before acting: when `content_scan.status` is `errored`, the `reason` is the cause of the error.